An enterprise whose data, context and security policies already live in Snowflake can use Claude-powered AI tools that run in that same platform. Snowflake's Claude Marketplace listing says these tools are purpose-built for governed enterprise data and that they serve every role. It names three products in which Claude does this work: Snowflake CoCo, Snowflake CoWork and Cortex Agents.